**Selectors, coordinates and viewport size in a WorkflowStep**

`WorkflowStep` is the record of a single action in the demonstration-recording pattern that Anthropic describes in its May 13, 2026 article "Best practices for computer and browser use with Claude". Claude in Chrome calls this pattern "Teach Mode". Each step deliberately stores both a selector and coordinates. Anthropic's reasoning is that selectors are more robust to layout changes, while coordinates give Claude a visual fallback when a selector breaks. The step also keeps the viewport dimensions, so coordinates can be scaled when playback happens in a different environment from the recording.

```python
selector: Optional[str] = None           # CSS selector or XPath
coordinates: Optional[dict] = None       # {"x": int, "y": int}
viewport_dimensions: Optional[dict] = None  # {"width": int, "height": int}
```